Writing a manifesto for a generative art movement, and only afterward coding the algorithm that brings it to life, is the approach Claude is invited to consider before it makes p5.js art. The manifesto-like text has a name, an algorithmic philosophy. The opening line of the instructions in the algorithmic-art skill from Anthropic's anthropics/skills repository defines it: "Algorithmic philosophies are computational aesthetic movements that are then expressed through code."